Skipping the pre-upgrade backup is easy to do by accident on Kubernetes. An operator downloads the latest self-hosted Claude Managed Agents archive, edits one setting, and runs `helm upgrade` from there, which can move the servers and the database to the newer release. The way to avoid it is to use the archive that matches the installed release. The cause is the chart's image choice: it picks its own release's image whenever the values specify neither `image.tag` nor `image.reference`.